Under **Access on linked accounts**, an organization approved for Anthropic's Cyber Verification Program turns on the program's access levels for each linked AWS account or Google Cloud project, meaning one that it has proved it administers. The control is on the program's page in the Verification Portal. Billing details can be requested first, and a change can take some time to reach the account. With Enterprise Frontier Safeguards (EFS), some platforms need different steps, so read "Use the Cyber Verification Program with Enterprise Frontier Safeguards" beforehand.